`ANTHROPIC_BASE_URL`, when given a custom value so that Claude Code connects through an LLM gateway or proxy, affects encryption coverage on Claude Platform. In that setup, customer-managed encryption keys (CMEK) don't apply to Claude Code's operational telemetry. The telemetry can be turned off by setting the `DISABLE_TELEMETRY` environment variable to `1`, for example in a shell:

```bash
export DISABLE_TELEMETRY=1
```